**Earlier action, on two conditions**

Local expertise and appropriate safeguards are the two conditions attached to the lesson drawn from the International Rescue Committee's (IRC) Claude Enterprise dashboard pilot in Burkina Faso. Paired with them, AI "can help teams turn existing information into earlier action—strengthening how programs respond to the needs of the people and communities they serve." Faster analysis alone was not presented as the whole lesson. This assessment, quoted in Anthropic's customer story on the IRC, belongs to Kristy Crabtree, the IRC's global lead of technology for programs.